When a logistics company closes a warehouse office, its systems administrator, Tomasz, needs his script to remove that site from the meeting-room setup. He searches for a permission with the word "delete" in it and finds nothing for sites.

The answer is a write scope. In Zoom's granular OAuth scopes, the permission strings assigned to API endpoints, "Add a location" and "Delete a location" for Zoom Rooms are listed with the same pair:

```
zoom_rooms:write:location:admin
zoom_rooms:write:location:master
```

Deleting a location is not listed with a delete scope in the Zoom plugin's `granular-scopes.md` reference, part of Anthropic's `knowledge-work-plugins` repository. Other Zoom Rooms calls do use that verb, for example `zoom_rooms:delete:tag:admin` for deleting a tag, so the guess was reasonable. If Tomasz's script already has the write scope for adding locations, it has the scope listed for deleting them too.